Catching a 400 error is how Claude Opus 4.1 code learns that input plus `max_tokens` is larger than the context window, at least when the `model-context-window-exceeded-2025-08-26` beta header is absent. Claude Opus 5.6 lets that request through if the input itself fits, so the limit shows up in the response instead. Should the response fill the window, it carries a stop reason that Python code can test for, `model_context_window_exceeded`:

```python
if response.stop_reason == "model_context_window_exceeded":
    # Handle context window limit appropriately
    pass
```